An online bike shop's support bot sends what the team believes is the same product catalog at the start of every Claude API request. They added `cache_control` markers, which set the breakpoints up to which prompt caching stores the prompt. Even so, `usage.cache_read_input_tokens`, the count of tokens served from cache, is zero on request after request.

Zero reads across repeated requests with supposedly identical prefixes point to a silent invalidator: something that changes the prompt without raising any error. Prompt caching is a prefix match on exact bytes, so a timestamp, a reordered JSON key or a different tool in the list invalidates everything after it.

The way to find it is to capture the rendered prompt of two requests and diff the bytes. Strip the `cache_control` markers first. The first difference inside the part that should be shared is where the cache broke.